Planning SEO (search engine optimization) work in Semrush can cover keyword research, competitor analysis, technical audits, rank tracking, backlinks, content optimization, reporting, and a review of API cost. The Claude marketplace carries a plugin whose listing names all eight of those as workflows it plans. That plugin is Semrush Skills - Automations.app, and its page is claude.com/marketplace/plugins/semrush-skills-automations-app.